**Beyond opening and closing tabs**

A front-end developer tests his team's website in Brave Browser. Having Claude open and switch tabs would be a start, but he wants to know whether it could also read what a page says and run a script in the browser.

The Brave (AppleScript) extension for Claude includes a tool for each need, in addition to its tab and navigation tools such as `switch_to_tab` and `open_url`. The tool `get_page_content` is for reading page content in Brave Browser, and `execute_javascript` is for running JavaScript there.

Page content reading and browser automation both appear among the abilities that the extension's Claude marketplace listing names, next to tab management and navigation. For the developer, `get_page_content` answers the question about reading a page and `execute_javascript` answers the one about scripts. They are two of the extension's ten tools.